Grant applications at a river-conservation charity come in several parts: budget, narrative and evidence. The charity's developer wants the parts farmed out to helpers and a second model consulted along the way, and has been scanning the Claude Managed Agents configuration for a separate setting per idea.

There is one place to look. The agent object, the persisted and versioned configuration that sessions reference by ID, has an optional field named `multiagent`. It is an object, and subagents, dynamic workflows and the advisor are all configured through it. It sits at the top level of the `POST /v1/agents` body, next to the required `name` and `model`.

An agent that works alone leaves `multiagent` out. If the charity also sets a session budget, a hard spend cap on a session, that single budget is shared across all threads, with no per-thread caps.